An "aligned" result from a heuristic comparison of regulatory text and company policies is not a certificate of compliance, and a "gap" result only gives a lawyer something to evaluate. Those limits apply to the step that sets newly published rules against a team's policy library in Anthropic's claude-for-legal repository. The step is the policy gap check of Reg Monitor (`reg-monitor`), a Managed Agent template, and it serves as a first pass without assessing legally whether a rule applies.